To find an animation made earlier with Claude, such as last week's all-hands explainer, look in the **Artifacts** tab. All animations a person creates are stored there, since each one is an artifact that Claude built from the Motion template. This applies to Claude Motion, the short-animation feature that Team and Enterprise plans have in beta.